# Troubleshooting: a Create Agent call does not work after moving to AWS or Google Cloud

**Situation.** A curl command that created a Managed Agents agent at `https://api.anthropic.com/v1/agents` was adapted for another platform and no longer succeeds.

**Check the shared parts first.** Create Agent is a beta endpoint, and `managed-agents-2026-04-01` must be present in the `anthropic-beta` header of every request. The examples for the Claude API, Claude Platform on AWS and Google Cloud (Anthropic managed) all keep that header, `anthropic-version: 2026-10-21` and the same JSON body. If either header was dropped during the edit, restore it. Only three things differ between the examples: URL, authentication and the workspace setting.

**On Claude Platform on AWS, confirm that:**

- The URL is `https://aws-external-anthropic.$AWS_REGION.api.aws/v1/agents`.
- The request is signed with SigV4, the AWS signature method, through `--aws-sigv4 "aws:amz:$AWS_REGION:aws-external-anthropic"`.
- Credentials are passed with `--user "$AWS_ACCESS_KEY_ID:$AWS_SECRET_ACCESS_KEY"`.
- The session token is sent with `-H "x-amz-security-token: $AWS_SESSION_TOKEN"`.
- The workspace is named with `-H "anthropic-workspace-id: $ANTHROPIC_AWS_WORKSPACE_ID"`.

The region variable occurs twice, once in the host name and once in the signing string.

**On Google Cloud (Anthropic managed), confirm that:**

- The URL is `https://claude.googleapis.com/v1/projects/$ANTHROPIC_GOOGLE_CLOUD_PROJECT/locations/global/workspaces/$ANTHROPIC_GOOGLE_CLOUD_WORKSPACE_ID/invoke/v1/agents`, with the project and the workspace ID filled into the path and `/invoke/` placed before `v1/agents`.
- The token is supplied by `-H "Authorization: Bearer $(gcloud auth application-default print-access-token)"`, in place of the `$ANTHROPIC_API_KEY` bearer value that the Claude API example uses.